**Worked example: two reset clocks on a paid Claude plan**

Dana has a Claude Pro subscription. Like other paid plans, it carries two types of usage limits, which are caps on how much she can use Claude over time: a session limit that resets every five hours and weekly limits that reset once a week. The two clocks start in different ways.

**The session clock follows Dana.** On Monday she sends her first message at 9:15 a.m., and that message opens the five-hour period. She works heavily and reaches the limit at 12:30 p.m. The reset is counted from the first message, so it comes at 2:15 p.m., when the limit resets in full and she can use Claude again. Had she begun at 11:00 a.m., the reset would have come at 4:00 p.m.

**The weekly clock follows the account.** Suppose the fixed reset time assigned to Dana's account is Thursday at 6:00 p.m. That day and time stay put no matter when she starts using Claude in a given week, and they do not depend on when her subscription began. Each cycle gives her the full weekly allowance.

**Reading both clocks.** Dana doesn't need to do the arithmetic. In Settings > Usage (claude.ai/settings/usage), "Current session" shows how much of the five-hour limit she has used and the time remaining, and her next weekly reset time is shown there too.

If Dana held a verified Ultra account, the session calculation would not apply, because those accounts have no five-hour limit.